**The model ID changed and the request now fails with 400**

A request that worked on an older model can be rejected once it points at a model with preserved thinking, for example Claude Sonnet 5.6 or Claude Fable 5.2. One cause is a leftover setting:

```json
"thinking": {"type": "enabled"}
```

These models refuse that type. Change the value to `"adaptive"`, or delete the field and get adaptive thinking anyway. If the old value was `"between_tools"` or `"disabled"`, look up whether the new model supports it before switching. In each case the field to inspect is `thinking`.